**Where the Swift language server for Claude Code comes from**

Installing the Swift toolchain also supplies the language server that gives Claude Code its code intelligence for Swift projects, because the server comes bundled with the toolchain. The expected result of a Swift installation is that a command named `sourcekit-lsp` should be found in the PATH, meaning the directories searched when a command is run. That command belongs to SourceKit-LSP, the server on which Anthropic's swift-lsp plugin for Claude Code relies.